An empty result when searching TRES for unidentified counterparty addresses likely means that every counterparty is already saved in the contacts list. It is a probable reason rather than a certain one, and the user should be told when no addresses turn up. Claude gets this instruction from the edge cases of tres-export-3rd-party-contacts, a skill in the TRES Finance plugin for Claude Code.